**`toolset_name` on computer use results: required or nice to have?**

Required. When you answer a member tool call from Claude's `computer_toolset_20260801` toolset, such as `left_click` or `type`, the `tool_result` must carry `"toolset_name": "computer"`, echoing the value on its `tool_use` block:

```json
{
  "type": "tool_result",
  "tool_use_id": "toolu_01Ppr3sZ3TnE9m6VUu4RyH2K",
  "toolset_name": "computer",
  "content": [{ "type": "text", "text": "OK" }]
}
```

The Messages API rejects a result in two cases: when `toolset_name` is missing, and when it names a different toolset from the `tool_use` block being answered. A correct `tool_use_id` doesn't make up for either. Copying the value from the incoming block avoids both mistakes. The rule covers every member result, so image results and `is_error` results include the field as well.